The 🟡 Medium rating in `/oss-review`, a skill in the ip-legal plugin of Anthropic's claude-for-legal repository, covers two kinds of finding. One is a permissive license whose attribution requirements haven't been wired into the build, for example a missing NOTICES file or a missing LICENSE in the distribution. The other is transitive copyleft, a copyleft license further down the dependency tree, sitting in a position that may or may not trigger depending on how the library is consumed.